The **Connect workload** wizard in the Claude Console sets up Workload Identity Federation for a SPIFFE or SPIRE workload that calls the Claude API. It lives on the Workload identity page at `platform.claude.com/keys/workload-identity`. After clicking **Connect workload**, choose **Custom OIDC**. The wizard then walks through three steps: registering the federation issuer, creating a service account, and creating a federation rule. The issuer and rule values are the same whether they are typed into the wizard or sent to the Admin API.